# Design note: why MCP event polling uses leases

**Context.** The Events extension for the Model Context Protocol (SEP-3415, created 2026-10-05) offers poll delivery through the request/response method `events/poll`. Its non-normative SDK guidance also defines the server hooks `on_subscribe` and `on_unsubscribe`, which provision and release upstream resources. A polling client that loses interest sends nothing, so whatever was provisioned for it would leak.

**Decision.** The server SDK models each poll subscription as a lease, a claim that lasts only while it is renewed. The first poll with a new key triggers `on_subscribe`, each repeat extends the lease, and expiry without renewal triggers `on_unsubscribe`.

**Identity.** A lease is identified by `(principal-or-null, eventName, canonicalHash(arguments))`: the authorized caller, the event name and a canonical hash of the subscription arguments. Two authenticated principals polling `slack.message` with identical arguments hold separate leases. On an unauthenticated server, every caller polling the same `(name, arguments)` shares a single lease, so a poll from any of them renews it.

**Duration.** The window is an SDK setting. In the example Python SDK:

```python
server = MCPServer(
    poll_subscription_ttl=timedelta(minutes=5),
)
```

Its default SHOULD be a small multiple of the server's typical `nextPollMs`, which keeps a well-behaved client from lapsing between two polls.

**Timeline with a five-minute window.** A client polls at 10:00 and `on_subscribe` fires. Polls at 10:01 and 10:02 renew the lease. The client then stops, the lease runs out five minutes after the last renewal, and `on_unsubscribe` releases the upstream listener.

SEP-3415 is Final and preserved as a historical record, so the current MCP specification is authoritative for later changes.